The QuickStart plugin for Claude, an accounting plugin built for early-stage tech startups, has five reporting tools among the 24 on its marketplace listing. They are:

- `report_catalog`
- `describe_report`
- `configure_report`
- `report_filter_values`
- `run_report`

Reporting is also one of the areas that the listing says QuickStart brings into Claude, along with accounting, banking, subscriptions and SaaS (software as a service) metrics.